A podcast producer's recording tool shuts down as soon as an interview on Zoom ends, and the engineer who maintains it wonders how long it should stay open before handling the video file.

With Zoom Meeting SDK local recording on Windows, an app must wait after `StopRecording()` until `zTscoder.exe`, the encoder that converts the recording to MP4, has finished. The integration example in the partner-built Zoom plugin (Anthropic's knowledge-work-plugins repository) checks once per second with `Sleep(1000)` until the process is gone. It then processes the file, and only afterwards destroys the services and cleans up the SDK. Here `encoderProcess` is `L"zTscoder.exe"`, `encoderHasStarted` was set earlier when the process was seen, and `IsProcessRunning` is the example's helper for finding a process by name.

```cpp
while (encoderHasStarted && !encoderFinished) {
    if (!IsProcessRunning(encoderProcess)) {
        encoderFinished = true;
        processRecordingFile();
    }
    Sleep(1000);  // Check every second
}

if (meetingService) DestroyMeetingService(meetingService);
if (authService) DestroyAuthService(authService);
CleanUPSDK();
```